An organization on a Claude Team or Enterprise plan may not want users picking **Skip all approvals** when they run scheduled tasks or use the desktop app's built-in browser. That choice can be taken away at the organization level. Go to **Organization settings > Capabilities** and switch off the setting named **Allow "Skip all approvals" mode**.